**An automatic upgrade that triggers one large charge**

A home-renovation estimator on Claude Opus 5.5 loads floor plans and supplier prices into long chats. Its developer added logic that starts every chat on short retention and moves to long retention once the customer first goes quiet. Each switch shows up as a single expensive turn.

With Claude prompt caching, choose between the 5-minute and 1-hour durations when the conversation starts, because switching later forces one full re-write. In Anthropic's test, the first turn added at 1 hour to a conversation cached at 5 minutes wrote the whole prompt again, once. At 100,000 tokens on Claude Opus 5.5, that cost $0.80 USD, compared with $0.02 USD of input for a turn that read the cache.

To fix the estimator, count the gaps between requests in past chats, pick a duration from that pattern, and use it from the first request.